**Q: What can I bring into Claude Design, and how do I get finished work out to my colleagues?**

Claude Design imports from your codebase or from DOCX, PPTX, and XLSX files.

For getting work out, you have a few routes. You can export to PPTX (PowerPoint), PDF, or HTML. You can hand the work off to Claude Code, or send it to other apps you already use. Anthropic's Help Center has more on the available destinations.

Links are another option. Work made with Claude Design is an artifact, and every artifact gets a share link. That link is private by default until you're ready to share it.